**Q: `/stats` in Code on standard Claude Desktop is counting sessions I never ran there. Bug?**

It's expected. On a device without the migration to Claude Enterprise turned on, standard Claude Desktop and Claude Desktop on third-party (3P) each list only their own Code sessions, but the transcripts aren't stored separately. **Code** in both modes and Claude Code in the terminal all keep their transcripts in one folder, `~/.claude/`. Each mode reads the transcripts in that folder to count usage. As a result, the figures that standard Claude Desktop shows for `/stats` in **Code** include sessions from standard mode, from 3P mode, and from the terminal.